If sandboxed tools in Claude Desktop must connect to a host that is reachable only over IPv6, a Claude for Government administrator can let them use the IPv6 connection of the member's computer. This requires Claude Desktop 1.52386.0 or later on macOS or Windows, and it has to be turned on because the default is off. The **Allowed network hosts** list of permitted hostnames remains in force. The switch on the **Config** page is called **IPv6 in the sandbox**.